A developer finds that answers from Claude Mythos 5.2 run longer than an application's interface can show and lowers the token-spending level, only to see answers of nearly the same length. The fix belongs in the prompt, which is what adjusts reply length and tone. The same holds for Claude Fable 5.2. On both models, the effort parameter of Claude Platform has almost no influence on how long a reply is.